The administrator of an aging inventory system learns that an agent team wants to connect to it. Staff have clicked through its screens for years without trouble, so he assumes the load won't be a concern.

Anthropic's article "Don't let infrastructure slow down your agent build" raises two issues under backend access and capacity. First, without API access to a system, an agent has no tool to call in production. Exposing that access is the system owner's work, and it can take months depending on the organization.

Second, the article calls capacity a frequently overlooked issue in Anthropic's experience. Most internal systems are built for humans and haven't been exposed through APIs. Their servers are rate limited: a human clicking is usually fine, but the limit isn't set to support multiple concurrent agent tool calls. The administrator therefore has both the API and the rate limit to consider.